An officer at a small provincial station drafts an email asking Anthropic, the company that makes Claude, for records in a theft investigation she is authorized to pursue. Her signature gives only a station nickname and a town name shared by places in several countries.

Anthropic asks that a law enforcement request for records state where the agency is located. Five location details belong in the email:

- the law enforcement agency's country
- the city
- the state or province
- the zip or postal code
- the law enforcement address

She replaces the signature with all five items written out. The email route is for agents authorized to gather evidence in connection with an official investigation, and Anthropic PBC releases account records solely in accordance with its Terms of Service and applicable law.